**Setting up a cost-reduction hillclimb. What has to be in `perf_fields`?**

`cost_usd`. In the `/claude-api hillclimb` workflow for a Claude-powered app, `_state.json` holds the loop's state, and its `perf_fields` entry lists performance fields. When the goal is cost, `cost_usd` must appear there. When the goal is latency, `latency_s` must appear there. Don't assume that the choices made while building the eval already cover this. The requirement holds whether or not you picked that field as a display column back then, because the goal forces the column. Check `perf_fields` as soon as the goal is agreed and add the field if it's missing.